The `termination-review` skill in Anthropic's employment-legal plugin names the highest-fabrication topics in termination-law memos. They are final-pay timing, OWBPA group/individual distinctions (OWBPA being the federal law on releases for employees 40 or over), state-specific NDA and non-disparagement rules such as CA SB 331, and NLRB positions such as McLaren Macomb. The list appears in the skill's example wording for the reviewer note when no research connector is available and citations come from training knowledge, with the advice to spot-check those topics first.